**No error, but did the model see my thinking blocks?**

*We copied saved Claude Sonnet 5.5 conversations into a second, unlinked account and continued them there. Every request succeeded, so I figure the thinking blocks were used.*

A successful request doesn't show that. As announced on September 28, 2026, thinking blocks produced by Claude Sonnet 5.5 worked only in the account that produced them or in an account linked to it. When any other account sent such a block, the Claude API dropped it before the model saw it, and the request still succeeded.

In your setup, then, the blocks were removed while the calls went through. To keep them in effect, send them from the original account or a linked one. Thinking blocks from earlier models were not affected by this rule.